A 39% improvement over baseline and a 29% improvement are the two gains Anthropic reported on September 29, 2025 from its internal evaluation set for agentic search, which measured agent performance on complex, multi-step tasks. The smaller number, 29%, came from using context editing, the Claude Developer Platform feature that clears stale tool content, by itself. The larger number, 39%, came from pairing context editing with the file-based memory tool.